Support keeps getting the same question at a travel startup: which roles are tied to a particular outside-tool hookup? Dana, who owns the internal Rust helpdesk bot, tried listing every role in the organization and got an answer much broader than the question.

The Anthropic Rust SDK has a list scoped to one connector. Calling `list(RbacRoleListParams)` on the beta resource `client.beta().organization().connectors().rbac_roles()` returns that connector's RBAC (role-based access control) roles through `GET /v1/organizations/connectors/{connector_id}/rbac_roles`. Awaiting it returns `Page<BetaConnectorRbacRole>`. It is distinct from `client.beta().organization().rbac_roles().list(RbacRoleListParams)`, which calls `GET /v1/organizations/rbac_roles` and returns `Page<BetaRbacRole>`.

```rust
// params: RbacRoleListParams
// returns Page<BetaConnectorRbacRole>
client.beta().organization().connectors().rbac_roles().list(params).await
```